**I have several English language learners this year, and by the time I get home I have no energy left to adapt tomorrow's lesson for them. Can Claude for Teachers take any of that off my plate?**

Yes. As part of a scheduled daily coaching routine, Claude for Teachers drafts the next day's lesson plan with supports for English language learners built in. The work happens while you are away. In the "Every Day at Four" example, the routine runs every school day at four while an elementary school teacher drives home: Claude reads the day's TeachFX recording, reports what worked and what to adjust, and drafts tomorrow's plan. Verified US K-12 educators get Claude for Teachers free.